**Q: We're building a Zoom integration for a lobby kiosk that has no browser. My understanding is that Device Flow is the right pick and that `client_credentials` is reserved for chat bots. Correct?**

Yes on both counts. The decision matrix in the OAuth flows guide of the Zoom plugin, a partner-built Claude plugin in anthropics/knowledge-work-plugins, sends a device without a browser, such as a TV, kiosk or IoT device, to Device Flow. Its grant type is:

```
urn:ietf:params:oauth:grant-type:device_code
```

The `client_credentials` grant type belongs to the Chatbot flow, and the matrix marks that flow as being for a Team Chat bot only, so it doesn't apply to the kiosk.